**Q: We've got User OAuth working for Zoom already. I assume our bot sends its messages through the same flow and the same `/v2/chat/users/me/messages` call?**

No, a bot takes a different route. The Zoom plugin's team-chat skill, part of Anthropic's knowledge-work-plugins repository, says to use client credentials with the Zoom Chatbot API when messages or actions should appear as a bot. The typical endpoint for sending a bot message is:

```
POST /v2/im/chat/messages
```

The call you named, `POST /v2/chat/users/me/messages`, belongs to the Team Chat API. It sends a message as the user and relies on User OAuth with the authorization code grant. For a message that appears under a bot's identity, the skill pairs the client credentials grant with the Chatbot API endpoint above.